Tomás runs a small bakery and already keeps his orders and calendar in a Google account. He wants to get into Claude using the details he types every day, without waiting for a message to land in his inbox.

"Continue with Google" on the Claude login screen fits this, because it logs him in with his Google account credentials. The option appears at claude.ai in a browser, in the desktop app and in the mobile apps. Clicking it opens a modal, a window over the login page, where he enters his Google email address and password. After he clicks "Next," he is authenticated into his Claude account.